**Who wrote it: the application or Claude?**

A `tool_result` with `"status": "running"` that reports partial output from an async tool call comes from the application. A note that Claude writes, as discussed alongside the models and `thinking.display` settings for text before tool calls, comes from Claude and isn't a result at all. A developer reading about both topics on Claude Platform will find that they share one label, so the context decides which is meant. That shared label is "progress update."